1280 bytes, or 640 samples, make up 20 ms of mono PCM audio at 32000 Hz. That is the chunk size the Zoom plugin's "Send Raw Audio" example prescribes for a Zoom Video SDK virtual mic on Windows, paired with a matching interval between sends:

```cpp
const int SAMPLES_PER_CHUNK = 640;
auto chunkInterval = std::chrono::milliseconds(20);
```

Each 20 ms chunk is passed to `IZoomVideoSDKAudioSender::send()`.